Anthropic's deployment guide for financial services, introduced on May 5, 2026, presents 10 pre-built finance agent templates. Among them are pitch builders, market researchers, KYC (know your customer) screeners, general ledger reconcilers, and month-end closers. Those five are the examples Anthropic named when it announced the guide in the article "Deploying Claude across financial services."